**One header for dropping thinking blocks and for seeing which were dropped**

Two separate needs on Claude Fable 5.2 share a prerequisite. One is visibility: after a move to a model that can't read earlier reasoning, `input_transformations` can report each discarded thinking block under `reason: "model_binding_mismatch"`. The other is tolerance for edited history: `thinking.block_binding.prefix_mismatch_behavior` can be set to `"drop_block"` so that a failed prefix check doesn't fail the request. Both depend on a beta value sent in the `anthropic-beta` header:

```text
anthropic-beta: thinking-binding-controls-2026-08-01
```